# Briefing: costs to surface before connecting a plant system

The custom-connector skill in Anthropic's Claude for Manufacturing plugin ranks connection methods on a seven-tier access ladder. Three of the tiers carry costs that the ladder wants examined before any work is committed.

**Community MCP server (Tier 2).** A zero price on the listing settles nothing. If the server depends on a paid commercial driver, for instance a JDBC licence or a vendor SDK, it is not free, so the evaluation covers dependencies as well as the licence. It also records who publishes and maintains the server and when it last changed, because a stale project turns into a fork that the integrator owns. Ownership arrives the moment the server breaks, for code someone else wrote. The choices are to fork it into the customer's control, or to set aside budget for a vendor API change that comes after the maintainer has left. The customer is told ahead of wiring.

**Custom API wrapper (Tier 3).** Some ERP vendors charge separately for API access, so confirm that the customer's license tier includes it. The ladder calls this the most common surprise at the tier and says late discovery costs a week. The other two pre-commitment checks are rate limits, measured against the data volume the skills need, and the auth model with its token lifetime. A token that expires every 90 days needs a renewal path known to the customer.

**Zapier or iPaaS bridge (Tier 5).** This route through an integration platform requires a paid plan and bills per task, so higher volume means a higher bill. Three further limits are stated before building. Fields absent from the connector are unavailable, and the connector usually exposes a fraction of the API. Polling delays data by minutes. An additional vendor sits in the data path, which aerospace, medical and defense manufacturers' IT must approve as a security and data-processing matter.